**Q: New solo here. What will the litigation-legal setup ask about my caseload, and why does it care how long my cases run?**

Section S1, "Practice shape and caseload", is the first section of the solo path in the `/cold-start-interview` skill of Anthropic's claude-for-legal litigation-legal plugin. It asks about five things: caseload size (roughly how many active matters, and what's too many), matter mix (plaintiff vs defense and practice areas), jurisdictions (states and courts, including federal if relevant), typical case duration, and capacity flags (the point where you stop accepting cases). A sentence is enough for matter mix. Case duration, whether weeks, months or years, helps downstream skills scale effort and deadline horizons.